The WebSocket connection of a Claude Enterprise MCP tunnel client (`tunnel-client`) is shared by all calls. When a connection closes, the calls on it end. A forward proxy placed between the tunnel client and Anthropic should therefore set no time limit and no size limit on the tunnel client's connections. Make this request to your network team for any forward proxy, including one that does not intercept TLS.